**Q: I saw something called Backstory in the Claude marketplace. What does it actually hook Claude up to?**

Backstory is a plugin in the Claude marketplace, found at claude.com/marketplace/plugins/backstory, and its tagline is "Get answers on every deal." Its job is to connect Claude to the deal and account history of your team. According to the listing, that history takes in every email, meeting, call, and CRM record. So the material that Claude can draw on through Backstory covers the team's communications as well as the entries kept in its CRM, the system where customer records are stored.